**What's the format of the lessons in the Claude Enterprise deployment course? Same structure each time?**

For the decision lessons, yes. In the Claude Academy course "Deploying Claude Enterprise with Confidence," every decision lesson walks the same three steps:

1. Your decision
2. The choices you can make
3. If you change this later

The course covers five decisions: Structure & Identity, Access, Governance, Spend, and Visibility. The steps line up with one of its learning goals, which is to choose among the options for each decision and weigh what it costs to change your mind later. Each decision is shown on Pluto, a fictional company, before you make it for your own organization.